**Hardening an implemented agent before it is deployed**

Between implementing an AI agent and deploying it, a developer may want to test it adversarially, evaluate it or harden it. Such a request might mention attack testing, persistence testing, swarm simulation or evaluation criteria, each of which is a listed trigger term for the skill that serves this stage. In the DataRobot Agent Skills plugin on the Claude marketplace, that pre-deployment skill is `datarobot-agent-assist-simulate`.